Not knowing a type name is no reason to delay writing a Claude API program with the Anthropic C# SDK. Reflection runs and XML-doc inspection done up front are slower than producing `Program.cs` and iterating. A developer picks a name consistent with how the SDK names its types, builds the project, and lets compiler output show what is wrong. For a mistaken member name, that output arrives in a few seconds and takes this form:

```text
error CS1061: 'X' does not contain a definition for 'Y'
```